`PG_PASSWORD` and `UPSTREAM_KEY` are the two lines of `secrets.env`, a short-lived file in the Kubernetes install of self-hosted Claude Managed Agents.

```bash
cat > secrets.env <<EOF
PG_PASSWORD=$(openssl rand -hex 32)
UPSTREAM_KEY=sk-ant-...
EOF
chmod 600 secrets.env
```

Edit the file so that your Claude API key replaces `sk-ant-...`. Once `source secrets.env` has loaded both variables, the password is stored as `PGPASSWORD` in the Secret `cma-server-db`, and the API key as `ANTHROPIC_API_KEY` in the Secret `cma-server-upstream`. Delete the file when the Secrets exist.